**Q: I assumed `starting_at` on the Claude Code Usage Report meant "everything from this date onward." Is that right? I want a whole month in one call.**

No. On the Claude API's beta endpoint `GET /v1/organizations/usage_report/claude_code`, `starting_at` selects one day, and the response holds metrics for that single day only. It does not open a date range. The parameter is required and takes a UTC date in YYYY-MM-DD format, such as `2026-07-01`.

To cover a month of Claude Code usage, send a separate request for each date and combine the results yourself:

```bash
curl -G https://api.anthropic.com/v1/organizations/usage_report/claude_code \
    -H 'anthropic-version: 2026-10-21' \
    -H "Authorization: Bearer $ANTHROPIC_API_KEY" \
    -d 'starting_at=2026-07-01'
```

Repeat it with `2026-07-02`, `2026-07-03` and so on. The days are UTC days, not days in your local time zone.